A QA tester has been told that notifications are "done" in the team's banking-quiz app, yet nobody has seen one arrive. He wants evidence before he signs off. The verify skill of the OneSignal plugin for Claude Code checks the integration end to end. It builds and runs the app, then waits for the first real device subscription to register. With a device subscribed, it sends a real test push and confirms delivery server-side, meaning on OneSignal's side, so the result rests on a message that was actually delivered. He can request this with "Send me a test notification and confirm it arrived", one of the prompts suggested for the plugin. Verify is the last of the plugin's three skills, after setup and credentials.